Priya works in finance operations, and her company's phone charges are split across several accounts. She asks a developer for a script that lists those accounts and pulls up the details of any one of them.

The Zoom Phone API covers this with its Billing Account endpoints. They are listed in `skills/rest-api/references/phone.md`, the Phone reference inside the partner-built Zoom plugin in Anthropic's knowledge-work-plugins repository. There are two, both GET requests, so they only read data. The base URL is `https://api.zoom.us/v2`.

```
GET /phone/billing_accounts                      listBillingAccount
GET /phone/billing_accounts/{billingAccountId}   GetABillingAccount
```

The first call lists billing accounts, and the second gets billing account details for one `billingAccountId`. The names on the right are operation IDs, the labels for each operation. Their capitalization differs: `listBillingAccount` starts in lowercase, while `GetABillingAccount` starts with a capital G.